**Connecting an unlisted service to Claude Tag**

An organization may use a tool that Claude Tag's **Add a connector** list doesn't include. As long as that tool has an HTTP API, an admin can still connect it. The path starts at `claude.ai/admin-settings/claude-tag`, the **Claude Tag** page in **Organization settings**. From there, the admin opens the **Claude's connectors** tab under **Claude's access**, clicks **Add**, and picks the entry at the bottom of the list, which is named **Custom connector**.